A developer of a game level design tool added a side panel to display the tips her agent receives from a second model. The panel never shows any text. Each message holds only `[{"type": "redacted"}]`, and she suspects the guidance is being lost.

Her agent runs on Claude Managed Agents (beta) with an advisor, a model that the primary thread consults mid-turn, set to `{"type": "enabled", "model": "claude-opus-5-6"}`. Claude Opus 5.6 is the default advisor choice, and it is a redacted advisor. The agent reads the advice on the server, while the client receives the redacted placeholder in place of the text. Nothing has gone missing and her code has no bug. Since the panel cannot print the advice from Claude Opus 5.6, she can change it to note that a consultation happened whenever an `agent.thread_message_received` event arrives with `from_agent_name` equal to `anthropic.advisor`.